**Q: What does the reg-gap-analysis skill in Anthropic's claude-for-legal repo do?**

It compares a new or changed regulation with a team's current privacy policy and practice, then reports where they differ. The skill is part of the privacy-legal plugin in Anthropic's claude-for-legal GitHub repository. It produces two things: a gap list, and a remediation plan that gives the fixes owners and dates.

The skill is meant for the moment when something moves in privacy law. Its own examples are a state passing a new privacy law, the ICO (Information Commissioner's Office) issuing new guidance, and the CPPA (California Privacy Protection Agency) finalizing regulations. In each case it helps the team find out what, if anything, has to change.